An agent that checks 3D-print files runs shell commands between its reasoning steps. Its developer has been adding timestamps to those commands by hand to learn whether the shell or the model takes longer.

OpenTelemetry tracing for Claude Managed Agents already separates them. Each agent turn has an `anthropic.session.turn` span, and its child spans cover:

- each model request, as `anthropic.model_request`;
- each tool that the Claude API runs, except in the cases listed in the tool span reference;
- each outcome evaluation.

A `bash` tool use appears as `anthropic.tool_use bash` with `gen_ai.tool.name = bash`. She filters on that attribute, then compares those durations with the `anthropic.model_request` spans in the same turn. Because of the listed exceptions, a turn may not have a span for every tool that the API ran.